Priya has already built an agent on the Messages API that looks up orders: Claude requests a tool, her Python code runs it, and the result goes back. Now she must drive a label-printing app that has only a graphical window, and she expects to design a whole new architecture.

She can keep the one she has. Computer use, which lets Claude operate desktop software through its screens, runs on the ordinary tool loop, except that some of the results are screenshots:

1. Claude asks for a screenshot.
2. Her program takes one and sends it back as an image.
3. Claude looks at the image and sends the next action, such as a click at given coordinates or some text to type.
4. Her program carries out that action.

These steps repeat until the task is done.